**An email to the primary owner, requesting access for project tag reports**

Subject: What I need to report Claude spend by cost code

Hi Dana,

I'm building a monthly report of our claude.ai project costs with the Usage and Cost Analytics API. Reports by project and project tag are in beta, under the beta header `analytics-usage-cost-2026-08-24`, and we qualify because we're a Claude Enterprise organization. The research group's Claude Console organization can't use them, so I'll break down its cost by workspace with the same API.

Two steps need you, as primary owner:

1. Turn on the Analytics API.
2. Create an Analytics API key with the `read:analytics` scope. Please create it for our own organization. I was offered the parent organization's key, but a parent organization's key can't report by project tag.

These items I'll arrange with the admin team:

- Confirming that we have access to project tags, the key-and-value labels that go on claude.ai projects.
- Getting the tag set on our projects. That can be done in claude.ai or through the Admin API.
- Working out the tag key. The tags page, at claude.ai/admin-settings/tags under Organization settings, lists our tag as Cost code. Written in lowercase with an underscore in place of the space, the key is `cost_code`.
- Updating my tools, since the SDK and the `ant` CLI both need to be on their latest version for this.

You also asked whether this report could stop any one person from overspending. It isn't the tool for that. A spend limit on each member is set with the Spend Limits API, which I can look at as a separate piece of work.

Thanks,
Ravi